A solo developer starting a travel-itinerary exporter has two snippets bookmarked for giving Claude shell access. One sets a special header and goes through the SDK's beta namespace, and the other is a single line. He wants to pick correctly.

The single line is the current version of the Claude API's bash tool, and new integrations should use it. In a Python SDK request:

```python
tools=[{"type": "bash_20250124", "name": "bash"}]
```

`bash_20250124` requires no beta header. All current Claude models accept it, as does every model from Claude Sonnet 3.7 (retired) onward.

His other snippet uses the earlier `bash_20241022`. That version works only with the October 2024 Claude Sonnet 3.5 model, which is retired. Requests that use it need the `anthropic-beta: computer-use-2024-10-22` header, and the SDK offers it solely in its beta namespace. For an exporter running on `claude-opus-5-6`, the older version is not an option.